**To keep my agents' identities apart on an MCP server, do I need one vault per agent?**

Not with workload authorization grants (WAG), the request-only Claude Managed Agents beta that lets an agent call an MCP server as itself. A `wag` credential in a vault says which MCP server to call. It doesn't say which agent is calling. Several agents can therefore use the same vault without sharing an identity. The grant, a short-lived JWT that Anthropic signs, carries the calling agent's own agent ID, and each agent receives its own access token. A triage agent and a reporting agent that both use one vault remain two distinct callers.